**This change breaks a policy file**

**This change breaks a policy file** is a title of the **Claude Approvals** check, which reports who still has to approve a GitHub pull request. It means that Approvals refuses the pull request's own copy of a policy file. The messages appear under **Policy files in this change** in the check's summary, and you fix the file in that same pull request. Separately, if the check's summary names your organization's policy file, fix that file in the config repository.